The team behind a fantasy football stats app keeps an internal wiki page for each Claude Platform feature it uses. A new engineer is filling in the page for the feature that lets Claude run scripts on player data and generate charts. One row of the template asks how long any working data stays around, and he assumed the answer was "gone once the response arrives."

That assumption is wrong for the code execution tool in the Claude API. The tool runs Claude's Bash commands and file operations in a sandboxed container, and container data is retained for up to 30 days. The tool is also not eligible for zero data retention (ZDR). His wiki row should record two things: ZDR eligibility is "not eligible," and retention of container data is "up to 30 days."